An Account ID, a Client ID and a Client Secret are the three credentials a developer collects when preparing a Zoom backend automation service. They come from an app configured in the Zoom Marketplace with the type Server-to-Server OAuth and three required scopes: `report:read:admin`, `user:write:admin` and `meeting:write:admin`. These setup steps are the first implementation step of "Backend Automation with Server-to-Server OAuth", a guide in the partner-built Zoom plugin for Claude.